Sailors using a marina booking app ask for free berths at several harbors at once. The harbor lookups do not depend on each other, and the developer wants them issued together.

Programmatic tool calling on the Claude API allows this. A tool whose definition has `"allowed_callers": ["code_execution_20260120"]` is exposed to Claude's code as an async Python function. The code, running in a code execution container, awaits it with top-level `await` and can run several calls in parallel with `asyncio.gather`. With a `query_database` tool, the script could contain:

```python
north, south = await asyncio.gather(
    query_database({"sql": "<sql>"}),
    query_database({"sql": "<sql>"}),
)
```

Each call returns a string holding the text of the `tool_result` that the app supplies. The request must include the code execution tool at version `code_execution_20260120` or later and use a supported model, for instance `claude-sonnet-5-5`.